A standard `tool_result` is the correct reply when Claude calls a developer's custom, client-side tool search tool in the Claude API. Its content array holds `tool_reference` blocks, each naming a discovered tool:

```json
{
  "type": "tool_result",
  "tool_use_id": "toolu_your_tool_id",
  "content": [{ "type": "tool_reference", "tool_name": "discovered_tool_name" }]
}
```

The `tool_search_tool_result` block type is a different thing. It is the server-side format of Anthropic's built-in tool search, and custom implementations don't use it.